Safe comments need no written justification, so Anthropic's Python moderation prompts for the Claude API request a reason only in certain cases. The binary example, `moderate_message`, wants one when a violation exists. The graded example, `assess_risk_level`, wants one when the risk level is greater than 0. A developer who needs still fewer output tokens can remove the reason from the response entirely. The JSON field that carries it is `"explanation"`, shown here as the graded prompt words it:

```text
"explanation": <Optional. Only include if risk level is greater than 0>
```